**One of my servers crashed and I've lost track of which Inspector tabs have connections open. Do I have to restart the whole MCP Inspector to clean up?**

No, use **Active Sessions** in the MCP Inspector web client. Click the **Active sessions** button in the header, just left of **Client settings**. It lists every session (a connection the web backend holds open) from every tab, so you can find one that outlived its tab or whose server crashed and end it without a restart. Each row gives the server and session ID, the transport, the status, the creation time, when a tab was last attached (`now`, or `never`), and how many events are queued for a tab to collect.